# Anatomy of the `tool_result` message in Claude's parallel tool use

After Claude requests several tools in one assistant turn, the application replies through the Claude API with a user message made of `tool_result` blocks. The fields in those blocks cover three outcomes: the call finished, the call was skipped, or the call is still in progress.

**`tool_use_id`** names the `tool_use` block, Claude's individual request, that a result answers. The pairing is one to one and holds whether the tools ran concurrently or in series.

**`content`** carries the output of a finished call, or the explanation for one that did not run.

**`is_error: true`** marks a call the application chose not to execute, for instance because the batch ran in sequence and an earlier step failed. Leaving such a call unanswered is not an option.

**`status: "running"`** belongs to async tools, an optional feature meant for slow custom tools. The block takes its place in the next user message, and the tool's output is delivered in messages that come later.

A reply with one completed call, one skipped call and a failed write between them has this content:

```json
[
  {"type": "tool_result", "tool_use_id": "toolu_00", "content": "2:30 PM PST"},
  {"type": "tool_result", "tool_use_id": "toolu_01", "is_error": true,
   "content": "write_file failed."},
  {"type": "tool_result", "tool_use_id": "toolu_02", "is_error": true,
   "content": "Not executed: the preceding write_file call failed."}
]
```

The layout of the message matters as well as its fields. For parallelism to keep working, the whole set arrives in that one user message, and any text content sits behind the final `tool_result`. The computer use and browser use tools differ on wording: each dictates the exact text for calls skipped in its batches.